An internal settings dashboard written in Rust has a form whose blank inputs become `None`. Its developer wraps each SDK setter in an `if let`, and still has no clean way to distinguish "say nothing about this field" from "wipe what is stored."

The Claude API Rust SDK (the `anthropic` crate, in beta) covers both meanings with `anthropic::OptionExt`. To pass an `Option` to the setter of a nullable field, import it and call one of two methods on the `Option`:

```rust
use anthropic::OptionExt;
```

With `.or_unset()`, a `None` leaves the field out of the request. With `.or_null()`, a `None` sends `null`, which often clears a stored value. The dashboard should call `.or_unset()` for inputs the user skipped and reserve `.or_null()` for inputs the user deliberately emptied.